# Briefing: What KoalaFix Receives, Keeps and Shows

KoalaFix is a Claude marketplace connector that runs a hosted, shared memory for software teams. This briefing summarizes how it handles data, as stated in its marketplace listing.

**What reaches the server.** The listing says the KoalaFix server gets only what Claude sends in a tool call. Notes that look like secrets or keys are refused.

**What is kept.** The listing names three kinds of stored data:

| Data | Stated period |
|---|---|
| What users and their agents save | Kept, with no period named |
| The topic of a team search that found nothing, with secrets removed | 14 days |
| Which facts each person was shown | 90 days |

**What reading leaves behind.** The `recall` tool reports what the team already knows, leading with a verdict and then giving the facts, notes and teammates' work. It makes no edits to saved facts or notes, but it does leave traces. It logs what was read, it extends the work leases of the person who called it, and it can flag repeated team searches that got no answer.

**Who sees a private note.** A note kept with the `save` tool is visible only to the person who saved it, with one exception: a full export of the organisation includes it. The `share` tool copies a private note to the team, and it does so when the user asks.